Developers who run Claude Code on pay-as-you-go API keys issued by a Commercial organization can be covered by zero data retention (ZDR), which keeps prompts and responses from being stored at rest after the response is returned, apart from legal or misuse exceptions. The condition is that the organization behind those keys has the right arrangement in place, namely Legacy ZDR for the Claude API.